Two questions settle where a file goes in a Claude request. Is the developer the only one who controls this instruction file? Then a system message is acceptable. Does the user expect Claude to follow it? Then a user message works. The remaining case is an instruction file open to changes by other people, such as an `AGENTS.md` or `CLAUDE.md`, or stored memory, which the user would not expect Claude to trust. From its very first version, such text is delivered only inside a `tool_result` block.